Orders keep arriving at a small online shoe store, yet the owner sees no conversions in Realize and suspects the tracking on her site. The Realize Plugin in the Claude plugin marketplace has a component for this problem, called `diagnose-tracking`. It examines the Taboola Pixel on an advertiser's site and asks three separate things: whether the pixel is installed correctly, whether it is actually firing, and whether it is feeding conversions into Realize. After the diagnosis, the component routes the fix. The shop owner's symptom concerns the third of those checks, but `diagnose-tracking` covers installation and firing as well, and the plugin's listing notes that its coverage includes the base pixel. She can describe the problem in natural language, since that is how the Realize Plugin is used.